Rafael joins a game studio whose projects live on Google Cloud. He is handed a script that is meant to reach Claude through GCP (Google Cloud Platform), but his new laptop has never been signed in, and he is unsure what to do before running it.

A reference answer in the evaluation of the Claude Cookbook guide "Retrieval augmented generation" (July 2, 2024) gave the authentication step as one command:

```bash
gcloud auth application-default login
```

Running it authenticates with GCP. In that recorded evaluation, the judge model, Claude 3.5 Sonnet, treated this command as the core instruction. It accepted a generated answer that also covered using the SDK and making requests afterward, since those additions did not contradict the authentication step. Rafael runs the command first and then tries his script. The instruction reflects guidance as of July 2024.